**Q: I believe StockPilot's weekly-report skill flags overdue purchase orders in every report it produces, daily ones included. Is that so?**

No, the aging-PO check is for the weekly report only. In the StockPilot weekly-report skill from anthropics/cwc-workshops, the check goes through each open purchase order (PO) and compares the days since it was placed with the supplier's `lead_time_days`. When the elapsed time is greater than the lead time, the PO is listed as aging. Its entry includes the supplier and the number of days overdue, so that ops can follow up.